**Cheat sheet, please: which Compliance API call goes with which kind of file ID?**

For Claude Enterprise chats and projects, match the endpoint to the ID's origin:

| ID came from | Content | Metadata only |
| --- | --- | --- |
| A message's `files` array | Download file content | Get file metadata |
| A `project_file` attachment | Download file content | Get file metadata |
| A message's `generated_files` array | Download a Claude-generated file | Get generated-file metadata |
| A `project_doc` attachment | Get project document content | Get project document metadata |

The two generated-file endpoints accept every ID in `generated_files`, whatever its prefix, so treat IDs as opaque strings when downloading content or reading metadata. Get project document content returns the document's plain-text content. Project attachment IDs of both kinds come from the project attachments endpoint.